A product marketer noticed a name on a webinar list. He wants to know whether this person has been browsing the company's site and what part the person might play in a purchase.

Two parts of the profile from the contact-research skill in the Common Room plugin (anthropics/knowledge-work-plugins) address this. Website Visits covers the last 12 weeks and gives a total visit count plus a list of the pages visited. It appears if visit data exists.

Spark Profile answers the second question. Spark is Common Room research that supplies professional background, influence signals and a persona: Champion, Economic Buyer, Technical Evaluator, End User or Gatekeeper. The skill tells Claude to include Spark Profile only when Spark data is non-null, and to show the persona type, a background summary and influence signals. If the attendee has no Spark data, that heading is omitted.